Async tools are a beta feature of Claude Managed Agents that lets an agent keep working, and keep responding to your messages, while its tool calls run. An ordinary tool call holds up the agent until the result arrives. In a session with async tools, an agent that starts a deploy lasting several minutes can draft the release note or answer a question before that deploy finishes.